The night before a behavioral interview, Lena scrolls through old emails hunting for a story about leadership and a number that proves her impact. Her past work is scattered across folders and memory.

A Skills Portfolio Log, an Excel workbook that Claude creates after analyzing her resume against her target roles, collects that evidence in one place. It can have five tabs. The project log lists completed projects with metrics. The skills inventory records proficiency levels and proof points. The quantified achievements tab holds resume-ready bullets. The STAR stories tab has detailed behavioral interview stories mapped to competencies such as leadership, collaboration or problem solving. The learning log tracks courses, books and workshops.

Lena shares her resume and job links, then asks Claude for a backward-looking evidence bank in Excel with those contents, built for mining resume bullets and cover letters.